**Updating JA4 firewall rules for Claude Code**

Firewall rules that match on JA4 fingerprints need two entries for Claude Code: keep the existing fingerprint and add the new one. The new fingerprint appears in TLS handshakes with most servers outside Anthropic. Its cause was a change in Claude Code 2.1.359 on January 5, 2027, which stopped including ML-DSA-44 in those handshakes.